A buyer sees `4471B` in a shop-floor export and can't tell whether it means `PN-4471-B` or some other part with a different prefix. Rung 3 of the normalization ladder, the ordered cleanup steps in the Claude for Manufacturing plugin's `data-consolidate` skill, covers this. It normalizes punctuation, so `PN-4471-B`, `PN_4471_B` and `PN4471B` collapse to one comparison form. A lost part prefix collapses too, but only where exactly one part on the `parts` tab matches once its prefix is dropped, and the prefix must be named in the log. If two or more parts would match, such as `PN-4471-B` and `AX-4471-B`, this rung matches nothing. The record is reported with every candidate, and the plant says which one is meant.